**Inherited a set of saved trace queries for our Claude Managed Agents sessions, all written in November 2026. Any that I should suspect?**

Check the ones about compactions. On December 16, 2026, Claude API tracing began covering compactions in Managed Agents sessions, and the location of two values changed. A compaction's model and its token usage were recorded from then on in the spans for that compaction's model requests. If an inherited query pulls either value from the compaction span, which is named `anthropic.compaction`, it is looking in the old place and has to be updated. Point it at the spans for the compaction's model requests.